# Checklist for writing and revising `lesson.json`

The `k12-lesson-plan-creation` skill in anthropics/k12-teacher-skills has Claude describe a whole lesson package in `lesson.json`, the file from which every document is made. These checks follow the skill's rules for it.

1. **The file comes first.** It is written at Step 5a on every path, ahead of any document. It should already fix the document set, all tasks, supports, answer spaces, vocabulary items, look-fors and teacher notes, plus the exact wording of text that appears in more than one document. That is what stops the lesson plan, student materials and observation template from contradicting each other.
2. **Changes start in the file.** A later content change is made in `lesson.json` before it reaches any document, and lesson content is never re-typed into a document from memory.
3. **Each page entry is complete.** An entry in `documents[]` needs `id`, `audience` (teacher or student), `eyebrow`, `title` and `sections` of `heading` and `blocks`; `meta` and `theme` are optional.
4. **Labels do not echo headings.** A block's `label` is a short lead-in, and repeating the section's `heading` says the same words twice.
5. **Orientation is set only for wide handouts.** `"orientation": "landscape"` affects Design pages and is ignored by the Word renderer. Its absence means portrait.
6. **Tiered student pages use neutral names.** If the teacher asked for leveled materials, they are called Group A (below grade level), Group B (at) and Group C (above), and the level wording stays in teacher-facing documents.
7. **The writing is tight and free of emoji.** No emoji go in JSON content. The content rules in `references/output.md` apply in full, and its brevity rules are hard requirements for every text field.